A business outside the US gets its books closed and a closed-books packet for its accountant, but no US estimate and no 1099 list. Claude is instructed to state the situation in a single line and to skip the US calculation, since the tax math is US federal. The decision rests on the `Country` value in the `## Business context` block, checked ahead of the book-closing step. This is how tax-prep, a skill in Anthropic's small-business plugin, handles country.